Players of a text adventure talk to a game master run by Claude, which moves characters by calling a tool that the studio wrote. The game server throws errors when a call arrives with a missing destination or a value of the wrong type. A developer added a response schema in `output_config.format`, yet that setting is not aimed at tool calls.

`output_config.format` belongs to JSON outputs, one of the two structured outputs features on Claude Platform. It sets only the format of Claude's response, and its schema does not apply to tool calls.

When invalid tool inputs are what break an application, the feature to choose is the other one, strict tool use. Setting `strict: true` on the movement tool guarantees schema validation on tool names and inputs. It works independently of JSON outputs, so the studio can use it with or without a response schema.